A token meant for a different recipient has to be turned away by a Model Context Protocol (MCP) server, since the 2026-07-28 authorization specification limits each server, at the MUST level, to tokens specifically intended for it. The server either rejects tokens that fail to name it or confirms by some other means that it is the intended recipient. The place where a token names the server is the audience claim.